**Q: We use Claude Platform on AWS. To delete a user profile, do I just hit api.anthropic.com with a bearer key?**

The AWS form of the Delete User Profile call (in the beta section of the Claude API reference) looks different. It targets a regional host, signs the request with AWS Signature Version 4 (SigV4) using your access key pair, and adds a session token and a workspace ID:

```bash
curl https://aws-external-anthropic.$AWS_REGION.api.aws/v1/user_profiles/$USER_PROFILE_ID \
    -X DELETE \
    -H 'anthropic-version: 2026-10-21' \
    --aws-sigv4 "aws:amz:$AWS_REGION:aws-external-anthropic" \
    --user "$AWS_ACCESS_KEY_ID:$AWS_SECRET_ACCESS_KEY" \
    -H "x-amz-security-token: $AWS_SESSION_TOKEN" \
    -H "anthropic-workspace-id: $ANTHROPIC_AWS_WORKSPACE_ID"
```

`$AWS_REGION` appears in both the hostname and the signing string. Stop sending the profile's `uprof_...` ID before deleting it.